The Anthropic Messages API is stateless, as described in the evaluation of the Claude Cookbook guide "Retrieval augmented generation" from July 2, 2024. Because of this, a multi-turn conversation with Claude requires the full conversation history to be sent with each request. That history covers both sides of the exchange: the previous user messages and the previous assistant messages.